# Briefing for teams adopting the Claude Security plugin

**Subject.** The Claude Security plugin for Claude Code is the in-session version of Claude Security, Anthropic's hosted product for vulnerability detection and patching. Its security policy contains four points that affect how a team runs and maintains it.

**Stay on the newest release.** The plugin has no long-lived support branches. Security fixes go to the latest released version, and the policy tells reporters to update to the newest version before reporting a vulnerability.

**Sandbox before touching doubtful code.** When the code is not fully trusted, the entire Claude Code session should be sandboxed first. The suggested tool is sandbox-runtime (https://github.com/anthropic-experimental/sandbox-runtime). It needs no container, and it enforces restrictions on the filesystem and the network at the OS level. Its README explains how to run Claude Code inside it.

**Use the private channel.** A security report does not belong in a public GitHub issue. The policy directs such reports privately to Anthropic's responsible disclosure program, and it points to https://www.anthropic.com/responsible-disclosure-policy for two things: the current reporting channel and the safe-harbor terms.

**Know where model-behavior reports go.** A team member may have a concern about the behavior of Claude models themselves, such as a jailbreak or harmful content. The policy lists that as out of scope for plugin vulnerabilities, while noting that the responsible disclosure channel "routes those too". One channel therefore receives both kinds of report, even though only a flaw in the plugin counts as a plugin vulnerability.